If a Claude Code plugin cannot resolve its paths, running `echo $CLAUDE_PLUGIN_ROOT` in a hook script tests the variable that the plugin's internal references rely on. The author should also swap every hardcoded path for `${CLAUDE_PLUGIN_ROOT}`, confirm that manifest paths are relative and begin with `./`, and make sure each referenced file really is at the stated location. These fixes are listed under "Path resolution errors" in plugin-structure, a skill in the plugin-dev plugin of Anthropic's claude-plugins-official repository.

```json
"command": "${CLAUDE_PLUGIN_ROOT}/scripts/tool.sh"
```